A product manager at a travel agency hears that one Claude model her team uses is "on its way out" and asks whether the booking assistant will stop working. Her engineer checks the `anthropic_models` data source in the Anthropic Terraform provider, where each item's `model_lifecycle` attribute shows one of three stages.

`active` means that the model is available for use, open to new adopters and not scheduled for retirement. `deprecated` means that it remains callable for organizations with existing access, but it is headed for retirement and closed to new adopters. `retired` means that it is no longer available, and inference requests naming it fail; it stays in the catalogue as the historical record of its retirement.

If the model shows `deprecated` and the agency has existing access, calls still work. If it shows `retired`, they fail.